While writing a tabletop game companion app, a developer notices that Claude can discuss dice games in general but cannot refer to the house rules his players invented last week. He had assumed that everything the model "knows" sits in one place.

Two separate things are involved. One is the large corpus of data the language model was trained on. The other is the context window, which is all the text Claude can reference when generating a response, including the response itself. The context window acts as the model's working memory.

For Claude to use the house rules, he has to place them in the Claude API request, for example in the system prompt or in `messages`. He should also leave room for the answer, since the reply Claude writes occupies the same window as the rules.